**Handover note: moving a running MCP tunnel behind the intercepting proxy**

To the engineer taking this over: our Claude Enterprise MCP tunnel runs on Helm, and its outbound connections will soon pass through a forward proxy that intercepts TLS. The network team will exempt the tunnel client from inspection.

**Why one image still gets rebuilt.** With the tunnel client exempt, an install that has its own certificates and no setup token builds nothing, while an install with a setup token adds the forward proxy's certificate authority (CA) to `tunnel-gateway`. Our setup token is revoked, but we still belong to the second group. The setup component created this install's CA, and for such an install the setup token rule continues to apply after revocation, because running setup again can fail if the forward proxy's CA is missing. `tunnel-client` stays as published.

**What goes in the build directory.** It starts empty and receives two files. The first is `forward-proxy-ca.crt`, the proxy's CA certificate in PEM format. Reject any copy that includes a private key or a CA other than the proxy's. The second is the Dockerfile:

```dockerfile
# check=skip=InvalidDefaultArgInFrom
ARG IMAGE
FROM ${IMAGE}
COPY --chmod=644 forward-proxy-ca.crt /etc/ssl/certs/forward-proxy-ca.crt
```

**Remaining Helm work, once the image is pushed:**

- Under the existing `gateway` key in `values.yaml`, fill in `gateway.image` with our `repository` and `digest`. The matching key for `tunnel-client` is `tunnel.client.image`, under the existing `tunnel` key, which we don't need to set for this change.
- Name a pull Secret under `imagePullSecrets`, and create that Secret ahead of the deployment.
- Render the chart and look for our digest on the gateway image.